Grouping skills into category folders keeps them out of session-start discovery in Claude Managed Agents (beta). The scan of a mounted GitHub repository goes only one directory below the root `.claude/skills`, so `.claude/skills/tools/code-review/SKILL.md` is too deep. Leaving out the skill's own folder, as in `.claude/skills/SKILL.md`, also fails, and so does dropping the `.claude` parent, as in `skills/code-review/SKILL.md`. For a code review skill, the location that does get discovered is `.claude/skills/code-review/SKILL.md`.